An observing planner for amateur astronomers gets a second model's help in choosing targets for the night. Afterwards users just ask about eyepieces, so the developer wants consultations off, and he wonders whether the earlier advice must be scrubbed from the history.

With the Claude API advisor tool (beta), no scrubbing is needed. When a later request omits the tool from `tools`, the model cannot call the advisor on that turn. The old `advisor_tool_result` blocks cause no error, provided the `advisor-tool-2026-03-01` beta header is still sent.

A 400 remains possible in two cases. One is a pending advisor call, after `pause_turn` or with `tool_use` in the same turn. The other is the history-editing check: removal invalidates earlier thinking blocks, and where the check is enforced the request fails unless `thinking.block_binding.prefix_mismatch_behavior` is `"drop_block"` (beta `thinking-binding-controls-2026-08-01`) on it and all later requests. Removing the advisor in a new conversation is the recommended route.